The first-message rule of the Claude Messages API fixes how a `messages` array opens: its initial entry must have the role `user`. An array that starts with an `assistant` entry does not meet the rule. This Anthropic Python SDK request complies, with the system prompt passed in the separate `system` parameter and a user turn at index 0.

```python
import anthropic

client = anthropic.Anthropic()
response = client.messages.create(
    model="claude-opus-5-6",
    max_tokens=1024,
    system="You are a helpful assistant.",
    messages=[{"role": "user", "content": "How do I boil an egg?"}],
)
```